The `href` on the Claude Linked billing button, in the Claude Platform OAuth beta, points to the route on your back end that starts the approval. Anthropic's sample gives that route as `/claude/billing/link`. The shortened markup below omits the logo's SVG contents:

```html
<a class="claude-button" href="/claude/billing/link">
  <svg ...>...</svg>
  Link your Claude organization
</a>
```

The path belongs to the application's own server.